**Which events move an enrollment's change time?**

Getting a badge, going from `enrolled` to `in_progress`, or moving a course to your organization each advance the change time on a Claude Academy enrollment, as does Claude Academy recording the enrollment in the first place. The most recent of these events wins. Further lessons under the same status don't count, so the value says little about how active a member is. The Admin API field is `updated_at`, written `updatedAt()` in Java, `updatedAt` in PHP, and `UpdatedAt` in Go and C#.